To extract battlecards through Claude there is a tool named `klue-cards_extract_battlecards`, and to remove them there is `klue-cards_delete_battlecards`. Making a new battlecard corresponds to `klue-cards_create_battlecard`, while revising one corresponds to `klue-cards_update_battlecard`. The create and update names are singular and the other two are plural. This set of four appears in the tool list of Klue, a connector in the Claude marketplace for competitive intelligence, win-loss data and deal support.